**Q: Inference hooks file checks: which uploads are in scope?**

Two kinds of upload in claude.ai are covered: files uploaded in chats and files uploaded in classic projects. That is the scope Anthropic gave when it announced file checks for Inference hooks on December 4, 2026, as a beta on Claude Enterprise. For a file uploaded in either place, your organization's endpoint can allow it or deny it before Claude stores it. File checks are off by default, so these uploads are checked only after an Owner turns on the Check files setting.